**Mid-stream refusal, no credit token. Would switching SDK language get it retried?**

*TypeScript hands it straight back to me. A colleague says Go and Python are more aggressive about retrying.*

Not for this case. A streamed refusal (`stop_reason: "refusal"`) that has no credit token and arrives partway through the output is returned to your code by the client-side fallback middleware (beta) in all seven Claude SDKs that have it: Python, Go, PHP, TypeScript, C#, Java, and Ruby.

The seven also agree on the opposite case: a streamed refusal that carries a credit token is retried everywhere. Your colleague is thinking of tokenless refusals that arrive before any output, where the languages do differ.

Check your `betas` option too. It defaults to `fallback-credit-2026-07-01`, and with an empty list refusals have no credit token.